**Q: Can I let just one or two organizations' API keys work in Claude Code cloud sessions rather than opening it to everybody?**

Yes, if your plan's **Capabilities** page shows the **Trusted organizations for sandboxes** list. That list allows keys from only the organizations you name, such as your Claude Console organization, whose keys count as another organization's in cloud sessions. On Team and Enterprise, an Owner edits it.

The list reaches beyond Claude Code. It also covers Cowork cloud sessions, Claude Tag, and code execution in Claude chats.

Add only organizations you trust, because malicious code in a sandbox could send data to any organization on the list.